# Side effects of a managed profile in Claude Desktop

An administrator who manages Claude Desktop through MDM or Group Policy can deploy a profile that holds the whole configuration, or a small one that sets only app-behavior keys such as `disableAutoUpdates` or `egressProxyUrl`. The small profile leaves the user's local configuration in place, but the device does not behave as it did before. Any Claude Desktop profile or policy changes several behaviors on the device simply by being there. Three of them, among others, are described below.

**Sessions in Windows Subsystem for Linux (WSL).** Claude Desktop refuses these sessions on a managed device. The only way to allow them is a machine policy under `HKLM` that sets `disableWslSessions` to `false`. A `false` set per user has no effect.

**Shell commands in Code sessions.** If the profile leaves the local configuration in place and the user's **Allowed egress hosts** setting is still **Not set**, Claude Code's sandbox turns on wherever it can run, and shell commands reach no host. A profile that carries the whole configuration handles this differently, because it lists the reachable hosts itself in the `allowedEgressHosts` key.

**File downloads from an SSH host or WSL.** The `remoteFileDownloads` key governs these downloads, and the meaning of an unset key depends on the device. With a profile or policy present, unset means `limited`. In Claude Desktop 6.6395.0 or later, unset means `all` on a device where the app finds no profile, no policy, and no other sign of an administrator. On those versions, the first profile deployed to a previously unmanaged device moves downloads from `all` to `limited` even if the profile never mentions the key.